**Q: We're running Agent Battle on a conference venue's wifi. My understanding is that attendees don't have to set up tunnels or expose anything on their laptops. Is that right?**

Yes, that is how Agent Battle, the Claude Managed Agents workshop in Anthropic's `cwc-workshops` repository, is built. Each participant runs Minecraft and a bot locally, and the bot connects outbound to the event server, the central service the host deploys at a public URL. The agent in Anthropic's cloud reaches the bot through that outbound connection, so participants never create tunnels and nothing on their machines is exposed to the internet. The presenter runbook, `HOST.md`, credits this outbound design as the reason the event works on venue wifi.